`source` is a read-only attribute in `items.limits` of the Anthropic Terraform provider's `anthropic_workspace_rate_limits` data source, and it shows where `value` comes from. `workspace` means that a workspace-level override is stored. `organization` means that no such override is stored, so the organization's value applies. Values marked `organization` are listed only when `include_inherited` is `true`, and for them `value` equals `org_limit`.

```hcl
data "anthropic_workspace_rate_limits" "example" {
  workspace_id      = "<workspace ID>"
  include_inherited = true
}
```